The team behind a grant-writing assistant on Claude Sonnet 5.5 has watched the API discard reasoning from an altered test conversation. They also want to see the harsher outcome, where the request is refused outright.

With preserved thinking, a `thinking` block whose preceding conversation was edited either loses its reasoning (`drop_block`) or fails the request (`error`). The Python probe's self-test covers the second path with one extra flag:

```text
python3 shared/preserved-thinking-migration/drop_block_probe.py --self-test --model <the target model id> --yes --mode error
```

The probe mints a thinking block and replays it both honestly and with the first user message changed. With `--mode error`, the edited replay is expected to return a 400 in place of a `thinking_dropped` entry, so that 400 is the passing result. The run sends the `thinking-binding-controls-2026-08-01` beta, its three requests are billed at normal rates, and it calls for a test key.